**Claude Desktop already picks up our proxy for local Code sessions. When do I deploy only `NO_PROXY`, and when do I need the full set of variables?**

It depends on what you want to change. The variables go in the `env` block of Claude Code's managed settings, and developers need Claude Desktop v1.44121.0 or later. There are two sets to choose from:

- Keep the proxy that Desktop passes but skip it for certain hosts: deploy `NO_PROXY` by itself.
- Use a different proxy address: deploy `HTTPS_PROXY`, `HTTP_PROXY`, and `NO_PROXY` together.

Where a computer has no Claude Code managed settings yet, add `parentSettingsBehavior` set to `"merge"`. Creating a managed settings file on Windows also disables WSL sessions until you allow them.